Phase 1 of the `/feature-dev` command in the Feature Development Plugin (anthropics/claude-plugins-official) is called Discovery, and its goal is to understand what needs to be built. Claude is told first to create a todo list containing all phases. If the feature is unclear, it is to ask the user what problem they are solving, what the feature should do, and whether there are any constraints or requirements. The phase ends with Claude summarizing its understanding and confirming it with the user.